**Office hours: why does my sandbox print a strange value for the API key?**

*I stored a Notion key in a Claude Managed Agents (beta) vault with the Python SDK. Inside the sandbox, `NOTION_API_KEY` holds something else.*

```python
env_credential = client.beta.vaults.credentials.create(
    vault_id=vault.id,
    display_name="Notion API key for sandbox",
    auth={
        "type": "environment_variable",
        "secret_name": "NOTION_API_KEY",
        "secret_value": "ntn_your-secret-here",
        "networking": {"type": "limited", "allowed_hosts": ["api.notion.com"]},
        "injection_location": {"header": True},
    },
)
```

That is expected. The variable contains an opaque placeholder, and the real secret replaces it at egress, when the request leaves the sandbox.

*Will every client cope with that?*

No. The client has to send the value unchanged, in a location that `injection_location` enables. A tool that validates the key's format on startup might reject the placeholder, and a signing scheme such as AWS SigV4 computes an invalid signature from it.

*Was `{"header": True}` the right choice?*

For a service that reads its key from a header, as most do, it is the narrower configuration. The request body is the broader exposure surface because it is often assembled from content the agent is working with. To confirm the setting, read `env_credential.auth.injection_location`, which here shows `header` as True and `body` as False.

*A teammate made a credential in the Claude Console for a client that posts its secret in a form-encoded body, and it fails.*

Console-created credentials enable header injection only, so the placeholder goes through literally and the service returns its own authentication error. Turn on body injection in the Console form when creating the credential, or update the existing one with `{"injection_location": {"body": true}}`.